**Q: I'm putting together an evidence review and want both trials and published papers. Where does the Arca Life Sciences plugin pull those from?**

Trials come from ClinicalTrials.gov, including phase 3 trials and clinical evidence, according to the plugin's Claude marketplace listing. For literature search, Arca Life Sciences (Arca FDA, Trials & PubMed) uses PubMed and Europe PMC, covering biomedical literature such as scientific and research papers, systematic reviews and meta-analyses, along with citation counts and open access papers. Its public health research includes CDC data. Results are cited to the original sources. The search runs over records that Arca mirrors, so it is not complete coverage of each database.